Strict tool use covers tool names as well as tool arguments. In a Claude API response that ends with the stop reason `tool_use`, the `name` field of a `tool_use` block is always valid. Valid here has a specific meaning: the name comes from the tools that the request provided or from server tools. The feature is turned on by setting `strict: true` in a tool definition, and the name guarantee depends on that `tool_use` stop reason.